A new hire joins the incident channel, sees Claude posting at various hours, and can't tell which jobs exist or which are still on trial. Routine 4 in Anthropic's oncall-kit, the routine registry, gives her one place to look. A human pastes it once from `templates/routines.md`, and Claude curates it afterwards:

```
@Claude maintain the "Standing work in this channel" canvas (or pinned
note): whenever a routine here is created, edited, promoted from shadow,
or disabled, update the registry — each routine's name, schedule, one-line
purpose, live/shadow status, and last-changed date. End it with: "to
change when/where, edit the routine here; to change how/policy, PR
{{repo}}."
```

A routine is a standing instruction in the channel, and the registry is updated whenever one is created, edited, promoted from shadow or disabled. She opens the canvas or pinned note and reads each routine's name, schedule, one-line purpose, live/shadow status and last-changed date. Its closing line tells her where each kind of change goes.